Tomas sells handmade leather goods at markets and tracks everything in a spreadsheet. He uses neither Shopify nor Stripe, and he assumes that a tool which reads from those services has nothing for him.

He can still get a recommendation on what to promote. The content-strategy skill in Anthropic's Small Business plugin keeps a sales-CSV path, in which the sales data comes from a comma-separated file instead of a connected service. After Shopify and Stripe were added as sources, that path still produces the same brief. This fits the plugin's general design: its README says every skill still works with no tools connected, from a CSV export, a pasted email, an uploaded PDF or plain conversation. Tomas can export his spreadsheet as a CSV and supply it as the sales data for his brief.